**Done** is the button that finishes an edit of a `.tex` file in Claude Science, on Enterprise plans or when the file opens with an **Edit** button. After you select it, Claude saves the file and compiles a new PDF. One case differs: if Claude made the file on your own compute, **Done** saves your changes without compiling them, and you need to ask Claude for a new PDF.